Two engineering directors at the same company ask about patents that could block their products. One product is six months from release, and the other has been on shelves since spring. The `fto-triage` skill in Anthropic's ip-legal plugin, from the claude-for-legal repository, treats these cases differently, which is why its intake asks, "How close is this to launch?"

For a product that is months out, the skill considers the freedom-to-operate triage early, and design-around is on the table. For a product that is already shipping, the skill describes the work as being in "cover-our-downside mode." Each director supplies this timing answer along with the other four intake items: the product description, technical detail, jurisdictions and known patents. In neither case does the skill conclude that a product is clear to launch.